Most Compliance API failures can be classified by HTTP status and `error.type`, and message strings are normally a poor thing to match because they might be reworded. A few errors force a client to inspect the wording anyway. One such group comes from the endpoints for local sessions (sessions on users' machines), where an index outage, unavailable transcript content, unevaluated retention overrides and unreadable tags all arrive with the same status and type. Only the message text separates these four cases, each of which is a 503 `overloaded_error`.